The evidence check is a line in a Claude Fable 5 prompt that applies before any command altering system state, with restarts, deletes and config edits as the named examples. It makes the model confirm that what it has observed supports the particular action it is about to take. The wording can be:

```text
Before running a command that changes system state (restarts, deletes, config edits), check that the evidence actually supports that specific action. A signal that pattern-matches to a known failure may have a different cause.
```